**If I add a deny rule in Claude Code, will it also catch tool calls that a mod fires off on its own?**

Don't depend on it. Claude Code's permission rules pre-approve, deny, or require approval for actions, but a rule shouldn't be relied on to stop a tool call that a mod makes itself.

This is easy to confuse with a neighboring case. When Claude makes the call and a mod that isn't your organization's approves it through `tool.check`, the built-in guard keeps a deny rule's refusal in force by default. That guard loads by default with managed settings, a `managed-mcp.json` file, or a Team or Enterprise `/login` as the session's credential. The protection is about Claude's calls, so decide whether you trust a mod without assuming a rule will contain its own.